**Q: What does "build the box" mean in the last numbered section of the depo outline?**

That phrase belongs to section V, the pivot fact sequence, in the outline template of the `/deposition-prep` skill (litigation-legal plugin, Anthropic's claude-for-legal repository). The pivot fact is the thing the case turns on, and the template calls this "the tightest section." Every question is yes/no and establishes a single fact, and that run of answers forms the box. Elsewhere, the skill says question form for the pivot fact follows witness posture: tight closed leading questions for adverse witnesses, controlled open for friendly, mixed for neutral.

```markdown
[This is the tightest section. Every question is a yes/no. Every question establishes one fact. Build the box.]
```